**Q: I'd like the whole team to load both `CLAUDE.md` and `AGENTS.md` in Claude Code. I can just commit the option to the repo's `.claude/settings.json`, right?**

No. A project's `.claude/settings.json` is not read for plugin options. The option, `instructionFiles`, belongs to the built-in agents-md plugin, and by hand it goes in user settings (`~/.claude/settings.json`), `--settings` or managed settings:

```json
{
  "pluginConfigs": {
    "agents-md@builtin": {
      "options": { "instructionFiles": "claude-md-and-agents-md" }
    }
  }
}
```

You can also skip the JSON. In `/config`, the row "Project instructions" is a picker over the four values: `claude-md`, `claude-md-or-agents-md`, `claude-md-and-agents-md` and `managed-only`, each described there.